Members of a climbing gym book classes through an agent, which asks the gym's server to reserve each spot. After a server restart, the developer faces a dilemma: rerun every reservation request found in the log and risk double bookings, or ignore them and leave some unanswered.

Neither is right for Claude Managed Agents (beta). After reconnecting and fetching history with `client.beta.sessions.events.list()`, sort the calls found there:

- A call that already has a result must not be started.
- A call that the client's own record shows it started must not be started again.
- Every remaining call should be answered; a custom tool call takes a `user.custom_tool_result` event.

The second check depends on the client keeping its own record of started calls, because a call may have been started without having a result in the history yet. Sessions that use async tools have separate reconnection guidance.